The afternoon after an administrator at a media company added a pre-edit check, a video tools developer named Jonas found that Claude Code would no longer start on his machine. It had worked that morning.

The check was added as `hooks` in the JSON of the Enterprise Admin Console, a setting that Claude Code 2.1.336 or later applies by running commands on the developer's computer. Once the JSON sets `hooks`, Claude Code doesn't use the organization's connection on a computer that doesn't accept the organization's commands. It also doesn't start there, unless the developer or the computer sets a provider.

Administrators should check for such computers before saving. A computer with no managed settings accepts the commands unless another organization's commands ran in the developer's user account in the last 30 days, which is worth ruling out for Jonas.